Nine hours of study, 67 lessons, 8 quizzes and a completion badge: those figures describe the Claude Academy course that teaches prompting, tool use, retrieval-augmented generation, agents and the Model Context Protocol with the Claude API. The course is called "Building with the Claude API". A software engineer estimating the commitment can plan around the 9-hour figure, keeping in mind the notice that the course will retire soon.